People tell a smart home assistant to dim the lights dozens of times a day. Its developer hid every device tool until needed, and now each new conversation opens with Claude hunting for the lighting tool before it can act.

With the Claude API's tool search tool, a tool without `defer_loading` loads into context immediately, and Claude can call it with no search. The 3–5 most frequently used tools should stay that way. In this Python `tools` list for `claude-opus-5-6`, `set_light` is visible from the start and `drain_pool` waits to be discovered:

```python
tools = [
    {"type": "tool_search_tool_bm25_20251119", "name": "tool_search_tool_bm25"},
    {
        "name": "set_light",
        "description": "Set the brightness of a room's lights",
        "input_schema": {
            "type": "object",
            "properties": {"room": {"type": "string"}, "level": {"type": "string"}},
            "required": ["room"],
        },
    },
    {
        "name": "drain_pool",
        "description": "Start draining a swimming pool",
        "input_schema": {
            "type": "object",
            "properties": {"pool": {"type": "string"}},
            "required": ["pool"],
        },
        "defer_loading": True,
    },
]
```

Tool search is available on Claude 4.5 and later models.